"I turned off web search, so where do I list our servers?" The question comes from a developer on a pharmacy-shelf labeling tool who has been hunting through her Claude agent's tool settings. In Claude Managed Agents (beta) for Rust, those two controls live on different resources. Network access is part of the environment's cloud config. The web fetch and web search tools are switched in the agent's toolset.

```rust
// Environment: network access
let network = BetaLimitedNetworkParams::new(); // hosts go in .allowed_hosts([...])
let params = EnvironmentCreateParams::new("labels-env")
    .config(BetaCloudConfigParams::new().networking(network));

// Agent toolset: web tools
let toolset = BetaManagedAgentsAgentToolset20260401Params::new()
    .add_config(BetaManagedAgentsWebFetchToolConfigParams::new().enabled(false))
    .add_config(BetaManagedAgentsWebSearchToolConfigParams::new().enabled(false));
```

The environment types come from `anthropic::types::beta::environments` and the toolset types from `anthropic::types::beta::agents`. Her server list goes on `network`, and the web tools stay off unless the job needs the web.